Planning meetings at a fitness-wearable company happen on Mondays, and the firmware lead wants a scan of Bluetooth and sensor news to start at nine that morning, California time. A calendar reminder to launch it by hand gets dismissed about half the time.

The deployment in the Field monitor quickstart for Claude Managed Agents already has this timing. Its `schedule` block uses a cron expression, a five-field pattern for recurring times, together with a named time zone:

```yaml
schedule:
  type: cron
  expression: "0 9 * * 1"
  timezone: America/Los_Angeles
```

The fields mean minute 0, hour 9, any day of the month, any month, and weekday 1, which is Monday. With `timezone` set to `America/Los_Angeles`, the agent runs weekly on Mondays at 9:00 Los Angeles time.